Four names appear twice in the contents of one Claude marketplace plugin built for limited partner (LP) investors, once as components and once as agents. The repeated names are `chronograph-look-through-exposure-scan`, `chronograph-gp-meeting-prep`, `chronograph-commitment-pacing-planner` and `chronograph-cashflow-forecast`. A fifth name appears once, as an orchestrator: `chronograph-lp-analyst`. The plugin that packages these components, agents and orchestrator is Chronograph LP.